**Q: I'm brand new to the Claude API. What's the least code I can write so it stops reprocessing my big prompt every turn, and how would I know it's working?**

You want automatic prompt caching, which stores content the model has already seen so later calls don't reprocess it. Add one top-level field to the request, and the API places the cache breakpoint (the marker for how much of the prompt to cache) for you. In Python, where `request` is the dict of arguments you send:

```python
request["cache_control"] = {"type": "ephemeral"}
```

To confirm it, look at `usage.cache_read_input_tokens` in the response to a later call, such as the second turn of the conversation. That field shows whether the cache was read. The savings last only while the start of the prompt stays identical between calls.